A developer who wants to install the code modernization plugin and run it against their own codebase can find both steps covered by Anthropic's Applied AI and Claude Code teams, along with an explanation of how the plugin works. The walkthrough is one of the listed learning topics of an Anthropic webinar offered on demand under the title "Modernizing Legacy Code with Claude Code."